A veterinary clinic's triage chatbot has to work through symptoms before it suggests how urgently a pet should be seen. The clinic manager asked the developer how much extra the "work it out first" step would add per token, and the developer went looking for a surcharge to put in the quote.

There is none to find. On the Claude API, that step is called thinking, and it has no price of its own. A cost estimate needs only two numbers: the model's input rate and its output rate. Tokens that Claude spends thinking are billed at the output rate, including when the response doesn't show them. Thinking blocks from earlier turns that stay in the context are billed at the input rate. For Claude Opus 5.5, that means $20 per million tokens for new thinking and $4 per million for retained blocks, in USD.